**How many CloudTrail denials should one afternoon of key work leave?**

*Yesterday I verified our AWS KMS key, attached it to a workspace, and later opened it on claude.ai. I figured only the first two count as checks, but CloudTrail shows more access-denied errors than that would explain.*

The third action counts too. On Claude Platform and Claude Enterprise, Anthropic checks a customer-managed encryption key (CMEK) whenever you verify it, attach it to a workspace, or view it on claude.ai. Every check adds four access-denied errors to AWS CloudTrail, and those errors are expected. One verify, one attach, and one view make three checks, which comes to twelve expected errors, and each further view on claude.ai adds four more.